A reviewer is reading a pull request to the `anthropic` Ruby gem that renames a public method. All automated checks passed, including one whose name promises to catch incompatible changes, and she wonders whether that settles the matter.

It does not, according to CLAUDE.md in anthropics/anthropic-sdk-ruby. CI's `./scripts/detect-breaking-changes` restores the release base's generated tests and `client_test.rb`, then re-runs `./scripts/lint` over them. Nothing in lint type-checks `test/`, so the script will not notice a removed or renamed method or keyword.

Removals from the public surface are therefore a review item. The guide's procedure is to deprecate first, with a forwarding alias plus a warning of this form:

```ruby
warn(…, category: :deprecated)
```

Removal comes later, in step with the other SDKs. The reviewer asks the author to keep the old name as a forwarding alias.